# Worked example: one agreement from review to signature

Suppose an in-house lawyer receives a vendor's agreement, saved as `vendor-msa.pdf`, and uses the Commercial Counsel plugin (`commercial-legal`) from Anthropic's claude-for-legal repository. Her team has connected a contract lifecycle management (CLM) system and DocuSign.

**Settling the side.** Her company is buying, so she is the customer. That matches what the plugin assumes in most reviews. Had her company been the vendor, she would have flagged it, and the review would have flipped the playbook polarity.

**Running the review.** She enters the command with the file name:

```
/commercial-legal:review vendor-msa.pdf
```

Because a CLM system is connected, the review checks for prior agreements with the same counterparty.

**Reading the output.** The plugin produces a deviation-by-deviation memo measured against the team's playbook, meaning its standing positions on contract terms. The memo offers specific redline language and names an approver. It is a draft for attorney review, so she reviews it, verifies it and makes the decisions.

**Recording the work.** The CLM connection lets the plugin create a record with the review memo attached. The same connection can bulk-load the renewal register, which holds cancel-by deadlines.

**Getting signatures.** With DocuSign connected, the plugin can route the envelope in approver order and track signature status afterward. Consequential actions such as sending are gated behind explicit confirmation, so she confirms before the envelope goes out.